**Keeping a weaker skill from merging unreviewed**

Suppose an edit to a Claude Code skill lowers the share of evals (graded test tasks) that pass. That edit should be reviewed before it is merged. Responsibility for approving it sits with the team that owns the configuration change, and logged runs let anyone compare results across time. The mechanism that enforces all this is a pass-rate threshold applied as a merge check, which is how Claude Academy's AI-native SDLC playbook gates configuration changes on eval results.